**Q: Got a 400 while fetching a model from the Claude API. What specific errors can this call return, and where do I read the code?**

Check `error.details.error_code` in the response body. The Claude API's beta Get a Model endpoint, `GET /v1/models/{model_id}`, has two specific error codes:

- `claude_code_key_creator_not_member`, with HTTP status 400
- `organization_on_hold`, with HTTP status 400

Because both share status 400, the status alone won't tell them apart, and your handler should branch on the `error_code` value. These two are not the only possible failures: like any method in the API, Get a Model can also return the general HTTP errors, so keep a fallback path for those.